Sign in with 1Password lets Claude in Chrome, the Google Chrome extension on paid Claude plans, continue past a login page. When a task requires signing in, Claude can request the login from 1Password instead of stopping there. You approve each request with biometrics. 1Password then fills the credential directly, so Claude never sees your password or one-time code. 1Password for Claude is in beta on macOS.